# Decision guide: which Claude API tool calls to make async

Async tools let an application reply at once to a slow tool call and send the result later, so an agent keeps going while the tool works. Use the following questions to decide when to do so.

**Does the setup qualify?** You need a model that supports async tools, your own tool loop, and the latest SDK or CLI version if you send requests with either.

**Is the call eligible?** Only a call to a custom tool can be async, and the feature is intended for custom tools that take minutes.

**Who decides, and when?** No field in a tool's definition marks it as async. A call becomes async when your application sends a running result, a `tool_result` with `"status": "running"`, as its first result. The choice is made call by call, and three policies are possible examples:

| Policy | What the application does |
| --- | --- |
| Always | It sends a running result for every call of a slow tool. |
| After a delay | It sends one only if the tool hasn't finished after a few seconds. |
| Claude chooses | It offers a tool input of its own, such as `run_in_background`. |

**What goes in the first reply?** Whichever policy you pick, keep the running result brief:

```json
{
  "type": "tool_result",
  "tool_use_id": "toolu_01",
  "content": "Started job 12. The tests are still running.",
  "status": "running"
}
```

On models that support async tools, content that reads like a final outcome can lead Claude to treat the call as finished. The work's output belongs in late results, which are the later `tool_result` blocks for that call. Text from sources outside your control stays out of the first result.

If the response made other calls, answer them in the same message as the running result.